Whether a particular Claude Platform request falls under Enterprise Frontier Safeguards (EFS) depends on the workspace it lands in, because this beta form of Zero Data Retention operates on entire workspaces. To find that workspace, look at what the request sends: either a Developer API key or a workspace ID selects it. An organization that keeps EFS traffic and other traffic in separate workspaces routes each request by sending the matching key or ID.